The minimal Inference hooks server (Claude Enterprise only) is an AI security server that allows everything. It handles `POST`, drains the whole body because transcripts can be megabytes, and replies HTTP 200 with the JSON verdict `{"action": "allow"}`. In this Python version, `protocol_version = "HTTP/1.1"` holds the connection open between verdicts.

```python
from http.server import BaseHTTPRequestHandler, ThreadingHTTPServer


class VerdictHandler(BaseHTTPRequestHandler):
    protocol_version = "HTTP/1.1"

    def do_POST(self):
        self.rfile.read(int(self.headers.get("Content-Length", 0)))
        verdict = b'{"action": "allow"}'
        self.send_response(200)
        self.send_header("Content-Type", "application/json")
        self.send_header("Content-Length", str(len(verdict)))
        self.end_headers()
        self.wfile.write(verdict)


ThreadingHTTPServer(("", 8000), VerdictHandler).serve_forever()
```